A solo maker of a fishing-knot tutor for iPhone has no server and doesn't want one. His plan lists three steps in order: pick a Claude model, tune prompts against it for a few weeks, then sort out authentication for launch.

One check should move to the front. Shipping without a back end in Claude for Foundation Models (the beta Swift package for Apple's Foundation Models framework, OS 27 betas) means using App Attest, set with `.appAttest` on the `auth:` parameter. For apps headed down that route, data retention is a consideration connected to the model, and Anthropic's guidance on models and data retention is meant to be read before a model is chosen.

So he reads that guidance first, and only then commits to a `ClaudeModel` constant such as `.sonnet5` or `.opus5_5` and starts tuning his knot explanations.